Suppose the prompt you are tuning in a Claude-powered app writes a retrieval index, and your eval grades the answers read out of that index. The score then depends on two things: the prompt text and whichever index happened to come out of a random generation process. Memory stores and synthesized corpora behave the same way. Before the first round of an eval hill-climb, find out how far the score moves from one generated artifact to the next. That quantity is the artifact's build variance.